**Q: We share JSON-output code across C#, PHP and Ruby, all using `output_format` on Claude Opus 4.5. What do we rename it to for Claude Fable 5.2, and does it apply to every organization?**

For code from Claude Opus 4.5 or earlier, `output_format` becomes `output_config.format`. The SDK spellings differ:

- **Ruby:** `output_config.format_`
- **Java and PHP:** `outputConfig.format`
- **C# and Go:** `OutputConfig.Format`

There is one exception. In an organization that uses customer-managed encryption keys (CMEK), Claude Fable 5.2 doesn't support structured outputs. Such an organization sends neither `output_format` nor `output_config.format` and validates the JSON in its own code.